**JWT Authorization Grant** is the identity provider type under which a self-hosted Claude Managed Agents deployment is added to a Keycloak realm that accepts its workload authorization grants. The provider is configured with the deployment's issuer URL. The administrator turns off **Use JWKS URL** and pastes the deployment's key set into the **Validating public key** field.